**Q: Anthropic told us our rate limits once, so they're fixed, right? I'd like to bake them into our proxy's Docker image and forget about them.**

They aren't fixed. Anthropic can adjust an organization's Claude API rate limits, and numbers baked into an image drift from the real ones when that happens. Have the proxy fetch the limits from the Rate Limits API, which is part of the Admin API, once at startup and again on a schedule. In the Anthropic Python SDK, with an Admin API key in `ANTHROPIC_API_KEY`, the read looks like this:

```python
client = anthropic.Anthropic()

for entry in client.organization.rate_limits.list():
    for limit in entry.limits:
        print(entry.group.id, limit.type, limit.value)
```

Replace the `print` with whatever updates your proxy's in-memory table, so that its values follow the limits actually configured.